How quickly can traffic climb again once the Claude API has returned a 429 for a ramp limit, its cap on how fast token usage on a model grows? First settle at a level where requests succeed. From there, add no more than one fixed increment each minute. The size of that increment depends on the model and can change, and the error message usually reports it next to the current ramp limit and the rate limit. The increment is called the step.